`CAP_SETFCAP` must be in the capability bounding set of a root caller (euid 0) of Anthropic Sandbox Runtime (srt) on Linux. Linux 5.12, and older distribution kernels that backported the change, let a user namespace map uid 0 only when its creator held that capability. Without it, every sandboxed command fails with `Operation not permitted` while writing a uid map, and `initialize()` refuses to start once bubblewrap has confirmed it. Docker's default set includes the capability, but `capsh --drop=cap_setfcap` or a tightened `CapabilityBoundingSet=` removes it. None of this applies to non-root users.